**A conversation about turning Claude's points into overlay markers**

Two engineers are discussing an overlay that marks points returned by the Claude API.

**Ana:** Which image do these numbers refer to?

**Ben:** The one Claude processed. The origin is its top-left corner. If the upload was within the model's limits, that is the upload itself. Ours was 1920x1080 on a standard-tier model, which means one other than Claude 4.7 and later, so it was downscaled to 1456x819.

**Ana:** I read that Claude pads images. Should I divide by 1456x840?

**Ben:** No. Padding brings each side up to a multiple of 28, but it is added only at the bottom and right, so the origin stays put. Divide by the resized size, never the padded one, and don't pad the upload either. Clamp first, then scale:

```python
def to_original(x, y, original_width, original_height, resized_width, resized_height):
    x = min(max(x, 0), resized_width)
    y = min(max(y, 0), resized_height)
    return (x * original_width / resized_width,
            y * original_height / resized_height)
```

The resized values must reflect the model we called. Using the other tier's limits shifts all the markers with no warning.

**Ana:** Could I avoid this by asking for positions on a 0 to 1000 scale?

**Ben:** Claude models on either tier handle normalized coordinates poorly. Have the prompt request absolute pixels and normalize in our code if needed.

**Ana:** And for the PDF uploads?

**Ben:** This function needs a known processed size. The server rasterizes PDF pages at dimensions we don't choose, so mapping back is unreliable. We should render those pages to images ourselves and send the images.